**Q: My reading is that Class 6, one-sided records, always means nothing is wrong. Is that how data-consolidate treats them?**

No. Before calling a record Class 6, the `data-consolidate` skill in the Claude for Manufacturing plugin checks whether another source records the very activity whose absence made the record one-sided. Examples are an NCR (nonconformance report), inspection rows or a lot citing a production work order with no output.

Where such evidence exists, the record stays Class 6 but carries `contradicted_by`, naming that source and record, and every consumer of the dataset treats it as an exception. One case does not qualify: downtime or maintenance on a machine with no production does not contradict anything.